Non-essential services is a group of hosts in the Required egress paths list, and it includes `www.claudeusercontent.com` and `www.google.com`. Claude Desktop connected to Claude for Government reaches these hosts for connector icons, the artifact preview frame, and the interactive widgets that some connectors display. Blocking this traffic does not stop the app: it runs, but without icons, previews, and widgets.